`endpoint_url` is a required argument of `anthropic_telemetry_destination` in the Anthropic Terraform provider. It holds the base URL of the collector's OTLP/HTTP endpoint, for example `https://gateway.example.com`. The URL must use `https` and a hostname; an IP address is not allowed. A port is optional, but if one is given it must be 443. The value cannot contain a query string, a fragment, or a username and password, and its length is at most 2,048 characters.